**Who ran the early experiments on Scribd's AI metadata project, and what gave them trouble?**

John Strenio, a Data Scientist on Scribd's Applied Research team, led the scoping and experimentation that opened the project, which aimed to generate metadata such as descriptions for user-uploaded documents. As he recalled in Anthropic's case study on Scribd, Inc.: "We started by testing language capabilities and summarization abilities across various models." The difficulty he named was measurement. In his words, "One of the difficulties in that experimentation phase was evaluating the quality of the models and the prompts we were using." Scribd, Inc. ultimately chose Claude for the work.